"Do not preamble" is a short prompt instruction that constrains Claude's output to just the desired answer, leaving out the conversational opening. The Claude Cookbook guide "Summarization with Claude" adds it to a summarization prompt for `claude-sonnet-5-5`, calls it often a good idea, and notes that it is particularly important when the prompt contains no other instructions. In that prompt it follows the document text, on this line:

```
Do not preamble. Wrap your entire summary in <summary></summary> tags.
```